To find out how Claude did on a test question, a developer sends it a prompt, collects the completion, holds that completion against a reference answer, and lets a grading method produce a result. These steps match the four pieces that usually make up an eval: the input prompt, the output, the "golden answer" and the score. The breakdown comes from "Building evals", a Claude Cookbook recipe published on March 3, 2024.